Sharing a quality-check report on Luminance or Kira output outside the privilege circle can waive privilege. The reason is that such a report is built from virtual data room (VDR) documents that are privileged, confidential, or both, and it carries the same status as those documents. For that reason the instruction is "Store with the matter's privileged files." This warning sits above the QA summary template in `ai-tool-handoff`, a skill of the corporate-legal plugin in Anthropic's claude-for-legal repository.